Several Claude model versions can count against one shared set of limits, while the web search tool and the Message Batches API are covered by entries of their own. The Rate Limits API in the Claude Admin API calls these units rate limit groups and returns one entry per group. To receive only one kind of group, send the `group_type` query parameter.